# Reference server versus production server: storefront-mcp-server

The `anthropics/commerce-agents` repository ships storefront-mcp-server as a reference MCP server for its hosted shopping agent on Managed Agents. Its README also describes how a production server should differ.

| Aspect | Reference server | Production server, per the README |
|---|---|---|
| Customer | One customer, named by `STOREFRONT_MCP_USER_ID` | Derived from the authenticated request |
| Session context | Tied to that single customer | A `ShoppingSessionContext` built per connection from the authenticated identity |
| Executor, cart, memory | Act for that one customer | Keyed by the authenticated identity |
| Access | Refuses non-loopback hosts by default | Behind HTTPS with a credential registered in a Managed Agents vault |

A user id is never a tool argument, so the customer is not something the agent passes in on a call.

The vault credential can take one of two shapes. One is a vault credential per customer session. The other is a service credential combined with a signed customer claim, which your gateway verifies on each request.

Using a host other than loopback requires `STOREFRONT_MCP_UNSAFE_ALLOW_NO_AUTH=1`. That setting declares that your authenticating gateway is in front of the server (see `commerce_common.mcp_server`); without it the server refuses the host.

Data can differ too. The default is the retail example's mock storefront, and `build_server` accepts your own backend and memory store classes instead:

```python
from storefront_mcp_server import build_server

server = build_server(backend=MyStorefrontBackend(), memory_store=MyMemoryStore())
server.run(transport="streamable-http")
```

The same function takes a `ShoppingAgentConfig` for caps and memory settings, and a `memory_write_filter`. `docs/safety.md` lists what the executor enforces.